Porting a large video-game mod takes an agent many steps, and its harness reports a shrinking allowance through `output_config.task_budget.remaining`. The developer adds server-side summaries, hits a 400, and removes the field from the summarizing call. The summary arrives, but the next ordinary step fails with a 400 as well.

Both errors have the same cause. On-demand compaction on the Claude API (beta `compact-2026-09-04`, requested with `"compaction": {"type": "summarize"}`) cannot be combined with `output_config.task_budget.remaining`. The field causes a 400 on the compaction request, and also on any request that carries the returned `compaction` block, the signed summary of the earlier messages.

Because that block stays first in the history on every later request, the harness has to stop sending `output_config.task_budget.remaining` for the rest of the conversation once it adopts the block.